**Positive controls in the Binder Gauntlet PD-L1 sample**

Binder Gauntlet is a skill in the GitHub repository anthropics/life-sciences for designing and checking de novo miniprotein binders. Its sample target is the IgV domain of human PD-L1, the immune-checkpoint ligand whose face the receptor PD-1 engages. The sample comes with a reference panel of control sequences in the folder `controls/`.

These controls get no separate treatment. Under Part A3 of the gauntlet, the skill's checking procedure, they pass through exactly the screen that the binder designs pass through. Part 3 of `rubric.md` then reads the panel of designs against the controls.

Two of the positive controls derive from PD-1. The first is the natural partner, the human PD-1 ectodomain, cut from the PD-1 chain of PDB entry 4ZQK. The second is an engineered high-affinity PD-1 variant that binds far more tightly, cut from the PD-1-variant chain of PDB entry 5IUS.

A third positive was chosen because the screen is known to see it. It is the Fv, the paired variable domains, of an approved anti-PD-L1 antibody, built as a single chain in the order VH–linker–VL from the heavy and light chains of PDB entry 5GRJ. This sequence is a construction. The file `backtests.md` §1 explains how and why, and also names the approved antibodies that the screen does not see.

One further control involves a different target altogether. Barstar with barnase, both chains taken from PDB entry 1BRS, serves as the panel's "ceiling".